A university IT developer is testing a staff roster sync from the terminal before writing any application code. The university uses Claude Enterprise (claude.ai), and she wants to know which credential to use and which headers a raw request needs.

User management endpoints in the Admin API require an Enterprise Admin API key for a Claude Enterprise organization. The key must carry the scope, meaning the named permission, that matches the request. Listing members needs `read:members`.

In cURL, the key goes in the `x-api-key` header, sent together with the `anthropic-version` header. Here `ANTHROPIC_API_KEY` holds the Admin API key and `API_VERSION` is her own shell variable holding the API version:

```bash
curl https://api.anthropic.com/v1/organizations/users \
  -H "x-api-key: $ANTHROPIC_API_KEY" \
  -H "anthropic-version: $API_VERSION"
```

If she later moves to the SDK or the `ant` CLI, those send both the key and the version header for her.